**Writing a runbook that leaves no surprise prompts**

A platform engineer at an airline-catering company is drafting instructions for colleagues who will connect the company's cloud accounts to Anthropic. She wants every question answered in the runbook ahead of time, so that nobody guesses halfway through.

One prompt deserves its own line. When you link an AWS account or a Google Cloud project in Anthropic's Verification Portal, the portal can ask what the account is used for. The question comes after verification access is granted and before you click **Verify**. It has two answers:

* **Internal use:** assistants, coding help, or data analysis for you or your team
* **Customer use:** a product or service that people outside your business use

She should record the answer for each AWS account and Google Cloud project. Some access levels work only with **Internal use**, and a later change needs Anthropic support.